Four things per case have to come out of every eval run used to iteratively improve a Claude-powered app: the complete transcript, the `model`, the `usage` and a grade dict, with all four originating in one model call. A team whose earlier eval already has its own results folder and file arrangement does not need to migrate, provided its runs yield that data. For hill-climbing, the existing results directory stays in use in place of the default layout.